**How do I stop people signing in with a personal account during migration?**

*I'm worried someone will open Claude Desktop, log in with their own Claude account, and wonder why nothing moved to Claude Enterprise. Can I prevent that?*

Set the optional `forceLoginOrgUUID` key to the organization ID you used for `importThirdPartyHistoryIntoOrgUUID`. The app then blocks Claude accounts outside that organization, keeping users away from personal accounts and other organizations, where nothing migrates. On Windows, in elevated PowerShell:

```powershell
reg add "HKLM\SOFTWARE\Policies\Claude" /v forceLoginOrgUUID /t REG_SZ /d "YOUR-ORGANIZATION-UUID" /f
```

If you're keeping the cloud provider keys and users click **Sign in with Claude Console**, add the ID of every Claude Console organization you permit to `forceLoginOrgUUID` as well.